For a quick operational check of a Zoom Probe SDK integration, the probe-sdk skill offers a 5-minute preflight and debugging checklist, kept in `RUNBOOK.md`. Questions about which `.env` keys exist, and where their values come from, are answered in `references/environment-variables.md`; those keys are optional. Both files ship with the skill as part of the Zoom plugin in Anthropic's knowledge-work-plugins repository.